**`ZoomSDKManager` (Win32, native C++)**

`ZoomSDKManager` is the native C++ manager class in the Zoom plugin's Win32 pattern for the Zoom Video SDK. It privately holds three pointers: the `IZoomVideoSDK` object, the `IZoomVideoSDKSession`, and a `CustomZoomDelegate`. Its public methods initialize the SDK, join a session, start video, preview video in a window handle (HWND) through the Canvas API, and subscribe to remote video.

```cpp
class ZoomSDKManager {
private:
    IZoomVideoSDK* m_pZoomSDK;
    IZoomVideoSDKSession* m_pSession;
    CustomZoomDelegate* m_pDelegate;
    
public:
    bool Initialize();
    bool JoinSession(const std::string& name, const std::string& token, ...);
    bool StartVideo();
    bool StartVideoPreview(HWND hwnd);  // Canvas API!
    bool SubscribeRemoteVideo(HWND hwnd, const std::string& userId);
};
```